**The agent changed but its deployment didn't (Terraform)**

After an apply updates the reporter agent, its deployment may still be on the previous version. That is the expected result in the Anthropic Terraform provider when the deployment names only the agent's `id`. To have the same apply carry the deployment forward, add `version` and reference the agent resource. Both forms go in the `agent` argument of `anthropic_beta_deployment`.

```hcl
# Stays on its version
agent = { agent = { id = anthropic_beta_agent.reporter.id } }

# Moves when an apply changes the agent
agent = { agent = { id = anthropic_beta_agent.reporter.id, version = anthropic_beta_agent.reporter.version } }
```